Backing off usually gets a client past a Claude API 429, but waiting a few more seconds accomplishes nothing once monthly spending has hit the cap of the usage tier. Calls then stay blocked until access resumes. Two signs identify the case. The response omits the `retry-after` header that tells a client how many seconds to wait, and a Messages API response sets `error.details.error_code` to `enforced_spend_limit_reached`.